Months of old messages clutter a plumber's Zoom Phone line. His nephew, who writes scripts for fun, offers a cleanup tool that marks voicemails as heard and clears out stale calls and recordings. The nephew asks which OAuth scope, meaning which named permission, such a tool must request.

The Zoom plugin in anthropics/knowledge-work-plugins keeps a reference of classic scopes, and it places the relevant APIs under `phone:write`. Four of them remove things: "Delete a user's call log", "Delete a user's call history", "Delete a call recording" and "Delete a voicemail". Three others update state: "Update Voicemail Read Status", "Update Recording Status" and "Update Auto Delete Field". Since `phone:write` is described as "View and manage your phone information", it fits a tool that tidies the plumber's own line, and the nephew requests it.